A sector analyst has finished the core of an earnings note and still holds extra material: a quarterly model, a few sharp exchanges from the call, and a competitor's results from last week. The earnings-analysis skill in Anthropic's earnings-reviewer plugin (financial-services repository) puts this in an optional appendix on pages 11-12 of the report.

Each part has its condition. Detailed quarterly models go in if space allows, with income statement detail and cash flow and balance sheet highlights. Call transcript highlights are optional and hold key Q&A excerpts and notable management quotes. A peer comparison appears if peers have reported, and it covers how results compare to competitors and the market share implications. Since this analyst's competitor has reported, that part applies. The appendix embeds the final charts: Chart 11 for peer comparison and Chart 12 for additional supporting charts.